To see how a Claude Design project's link was configured before someone changed its sharing, read the "before" values in the Compliance API activity feed (`GET /v1/compliance/activities`). Who the link used to be set for appears in `previous_scope`, and what link visitors used to be allowed to do appears in `previous_link_permission`. Both are optional and belong to `design_project_sharing_updated` activities. Treat the earlier scope as the project's own stored choice, not as proof of who could get in, since settings at the organization level can narrow access. A legacy "public" value may show up there.